A recipe-planning app sends a refused request to a second model, and its helper function rebuilds the beta list for whichever model it is calling. The developer notices that the retry never earns the discount she expected.

She is using fallback credit, a beta feature of the Claude API (`fallback-credit-2026-07-01`) that lets a refused request be retried on another model without paying to cache the conversation twice. The refusal returns a token in `stop_details.fallback_credit_token`, and the retry redeems it only when it sends the same betas as the refused request. A change of model is no reason to add a beta or drop one. Apart from a few exempt betas, such as the `fallback-credit` and `server-side-fallback` ones, any difference counts as `body_mismatch`. She should save the original beta list and reuse it, within the 5 minutes that the token lasts.